A research software engineer maintains three codebases: a TypeScript dashboard, a Python analysis package and a Go service. He wants to know which language support add-on for Claude Code fits each one.

The claude-automation-recommender skill, part of the claude-code-setup plugin in anthropics/claude-plugins-official, has a codebase-to-plugin quick reference that covers all three. It recommends typescript-lsp for a TypeScript project, pyright-lsp for a Python project and gopls-lsp for a Go project. These are official language server (LSP) plugins, and they are the three of the eleven listed LSP plugins that appear in the quick reference.

The skill analyzes code but does not modify files, so he installs the matching plugins himself:

```bash
/plugin install typescript-lsp
/plugin install pyright-lsp
/plugin install gopls-lsp
```